When nobody is present to approve spending, the limits have to come from what the user said before leaving. A dollar amount they stated authorizes billed Claude API runs up to that figure, and a duration they stated caps how long the work goes on. Absent any amount, no billed run happens: the free analysis is completed, and the timing work waits as one step for the user's approval. This is how `/claude-api latency-optimize` behaves when told to go on without the user.